A fitness-coaching startup has an MCP server that stores each user's name and workout history and passes some of it to an outside analytics vendor. The founder, Rafael, planned to add a single line saying "we respect your data" and submit it for listing with Anthropic. The Anthropic Software Directory Terms ask for more whenever the submitter or the software collects or shares user information or other personal data. Rafael must provide a privacy policy for the server and adhere to it. He must also provide all applicable third-party privacy policies, which here points to the analytics vendor's. Each of these policies has to describe clearly and accurately to users what user information Rafael and the third parties collect, and how Rafael and those third parties use and share it.